Career coaches sign up for Leila's résumé-feedback service with little more than a login. She wants Anthropic to recognize each coach as a separate customer, and she assumes she must first gather names and addresses to hand over.

Claude Platform handles this with user profiles, and Anthropic needs no identifying information about an end customer for a developer to create or use one. A user profile represents one end customer. Leila's backend, the code that serves the coaches, creates it with `POST /v1/user_profiles`. In the Python SDK:

```python
client = anthropic.Anthropic()

profile = client.user_profiles.create(
    external_user_details={"reference_id": "coach-4417"},
)

print(profile.id)
```

The returned ID is opaque and begins with `uprof_`, such as `uprof_011CZkZCu8hGbp5mYRQgUmz9`. Leila saves it on the coach's record and sends it on every Claude API request made for that coach. The `reference_id` here is her own identifier for the coach, and it is optional.